**Briefing: "Ship your first Managed Agent" at Code w/ Claude 2026 San Francisco**

*What it was.* "Ship your first Managed Agent" was a workshop at Code w/ Claude 2026 San Francisco, Anthropic's developer conference. Gagan Bhat of Anthropic led it on May 7, 2026, in a 45-minute slot that ran from 11:00AM to 11:45AM.

*What attendees built.* The project was an incident-investigator agent, which attendees were to build and ship in working form on Anthropic's Managed Agents platform. The whole build fit into six functions. Across those functions, the exercise covered the following work:

- defining an Agent,
- defining an Environment,
- defining a Session,
- streaming events,
- wiring up custom tools.

*What it set out to deliver.* The session description promised three takeaways. The first was concrete: an agent that runs. The second was conceptual: a mental model of the server-side loop on Managed Agents. The third looked ahead: a roadmap toward production features, with subagents, vaults and memory named as examples. In the description's own words, "You'll leave with a running agent, the mental model for the server-side loop, and a roadmap to production features like subagents, vaults, and memory."

*Conference recordings.* Anthropic recorded keynotes, demos and conversations with the teams behind Claude at Code w/ Claude 2026 San Francisco and offers them for replay.